# Post-incident review: a cleanup job rewrote tool history

**System.** An inventory agent on the Claude API, running on a model with preserved thinking and sending the beta header `inline-tools-2026-09-15`. Under preserved thinking, a replayed `thinking` block verifies only if the conversation before it is unchanged.

**Normal operation.** The agent repeats its `tools` array exactly as the first request sent it. Each later addition, redefinition or withdrawal is appended as a single `role: "system"` message. Nothing sent earlier moves, so old thinking keeps verifying.

**What happened.** An engineer redefined `check_stock` to accept a warehouse code. That step was correct: a `tool_addition` block carrying the full new definition under the existing name replaces the tool from that message onward. A cleanup job then found two definition messages for `check_stock` in stored conversations, judged the older one redundant and deleted it. Thinking produced after the deleted message stopped verifying.

**Cause.** A definition message that has been sent is ordinary history. Deleting it, or rewording it, is an edit like any other. It stays in the conversation even after its tool is replaced or withdrawn.

**A suspect that was cleared.** The retry layer sometimes appended the same `tool_addition` twice. This was harmless, because a definition identical to the current one of that name changes nothing.

**Actions.**
1. The cleanup job no longer touches `role: "system"` messages that define tools.
2. Header selection now scans the entire history. If an old definition has a dated tool `type` that needs its own beta header, that header goes on every later request of the conversation, even when the tool is long gone.
3. Redefinitions are checked for type before sending, since reusing a name for a different type of tool returns a 400.